`managedSourcesBehavior: "merge"` (Claude Code v2.1.242 or later) combines admin settings sources, yet some keys are read only from the source Claude Code would select under `"first-wins"`, the default mode. A lower source's value is ignored even when the selected source sets none. Examples are `apiKeyHelper`, `awsAuthRefresh`, `awsCredentialExport`, `gcpAuthRefresh`, `otelHeadersHelper`, `proxyAuthHelper`, `parentSettingsBehavior`, `modelPicker`, `policyHelper`, `permissions.defaultMode` and `customHeadersHelper`. For `customHeadersHelper`, an exception exists for a command set in the same source as `forceLoginGatewayUrl`.